On a weekend project, a Ruby script that has Claude write trivia questions for pub quiz nights, a hobbyist wants to watch a record of every Claude API call scroll by in his terminal. He has no monitoring service and no wish to set one up.

OpenTelemetry tracing in the Anthropic Ruby SDK can print each span, the timed record of one operation, straight to the console. The setup nests three pieces: a `ConsoleSpanExporter` is passed to a `SimpleSpanProcessor`, and that processor is added with `config.add_span_processor` inside the `OpenTelemetry::SDK.configure` block. Both classes live under `OpenTelemetry::SDK::Trace::Export`.

```ruby
require "anthropic"
require "opentelemetry/sdk"

OpenTelemetry::SDK.configure do |config|
  config.add_span_processor(
    OpenTelemetry::SDK::Trace::Export::SimpleSpanProcessor.new(
      OpenTelemetry::SDK::Trace::Export::ConsoleSpanExporter.new
    )
  )
end

client = Anthropic::Client.new
```

That block registers the tracer provider, and it must run before the first call that he wants traced.